`strictKnownMarketplaces` and `blockedMarketplaces` still take effect for Cowork users, even though Claude Code doesn't fetch server-managed settings from the claude.ai admin console in a Cowork session on the user's machine. claude.ai applies those two lists itself when a Cowork user adds a marketplace from a git repository on claude.ai, or from Cowork's **Customize** or **Plugins** page. Server-managed settings are available on Claude for Teams and Claude for Enterprise plans.